**Can the Celigo connector for Claude list anything besides flows? I figured flows were all it could show.**

It lists much more than flows. The Celigo connector, which Celigo offers in the Claude marketplace for its integrator.io automation platform, includes listing tools for a range of resources:

- list_connections
- list_apis
- list_exports
- list_environments
- list_file_definitions
- list_ai_agents
- list_guardrails
- list_audit_log_entries

As the names indicate, these cover connections, APIs, exports, environments, file definitions, AI agents, guardrails and audit log entries. They sit alongside flow tools such as list_flows and list_flow_runs in the connector's Tools list.